**So here's my situation: I prototyped a chart-reading feature with plain Messages API calls, and my lead wants it rebuilt as a Managed Agent, possibly on Claude Platform on AWS. Will image support survive either move?**

It will. Three platforms share the same coverage for vision, meaning image input to Claude: the Claude API, Claude Platform on AWS, and Claude Models on Google Cloud (Anthropic managed). On each of them, images are available through the Messages API and through Claude Managed Agents, and in both cases for all models. You can change the API, the platform among those three, or the model without losing image input. Don't confuse Claude Platform on AWS with Amazon Bedrock, which is a separate offering that accepts only base64 image sources.